Vault credential routes on Claude Platform on AWS, found under `/v1/vaults/{id}/credentials`, borrow the IAM actions of the Claude Managed Agents vault that contains them.

| Method and path under `/v1/vaults/{id}` | Action |
| --- | --- |
| `GET /credentials` | `GetVault` |
| `GET /credentials/{id}` | `GetVault` |
| `POST /credentials` | `UpdateVault` |
| `POST /credentials/{id}` | `UpdateVault` |
| `POST /credentials/{id}/archive` | `UpdateVault` |
| `DELETE /credentials/{id}` | `UpdateVault` |

`CreateVault`, `ListVaults`, `ArchiveVault` and `DeleteVault` authorize none of these six routes.